Backfill, for the Activity Feed of Anthropic's Compliance API, is a loop that pages through older activities using `last_id` and `has_more`. It starts from a stored cursor, or omits `after_id` to start from the beginning, and persists the final cursor only after every covered page is stored.

```text
cursor = stored_cursor
loop:
  if cursor is not null:
    page = GET /v1/compliance/activities?after_id={cursor}&limit=100
  else:
    page = GET /v1/compliance/activities?limit=100
  store(page.data)
  if page.last_id is not null:
    cursor = page.last_id
  if not page.has_more: break
persist(cursor)
```